A security director at a retail chain keeps getting reports of fake login pages, a phone call imitating an executive's voice, and emails that claim to come from "IT". She wants to know whether any one vendor covers all of these. Anthropic's customer case study on Doppel describes it as a unified platform that stops phishing and other social engineering attacks, meaning attacks that manipulate people. Its coverage extends to people and, increasingly, to the AI agents acting on their behalf. According to the case study, more than 300 customers rely on Doppel, among them dozens of the Fortune 500. These customers are enterprise security teams led by CISOs in financial services, healthcare, defense, tech, retail and more, and they use Doppel across every channel an attacker might use.